Every month a part-time bookkeeper for a bike repair shop writes the owner a recap, and every month he rearranges the paragraphs, unsure what belongs where. The sample profit-and-loss (P&L) narrative in the month-end-prep skill of Anthropic's Small Business plugin gives him an order to follow:

1. A bold headline with net income and its month-over-month change.
2. Revenue and what drove it.
3. Gross margin and why it moved.
4. Other expenses.
5. A numbered watch list for the next month.

In the sample, written for the candle maker Cascade Candle Co. for March 2024, the headline reports USD 4,150 net, up 34% from February. Revenue of USD 18,400 comes next, credited to the Spring Collection launch. Gross margin follows, down to 60% from 62% because of beeswax costs. Other expenses are called flat, with Shopify fees rising alongside sales, and three items for April close it.